Under the heading "Template-Specific Adaptation," the Content Mapping Reference of the pitch-deck skill in Anthropic's financial-services repository lists four rules to apply always. "Follow the template" means using the template's section names if they differ. "Match template style" means using its existing fonts, colors and bullet styles. "Preserve template structure" means not rearranging sections unless necessary. "Respect template spacing" means that content should fit the designated areas without overflow. The skill is part of the Pitch Agent plugin.